**Q: "HIPAA readiness" shows up in connection with Claude in Microsoft Foundry. Who is it meant for, and is eligibility automatic?**

It is a data handling arrangement for organizations that handle protected health information (PHI). An organization has to request it, and eligibility is conditional: Claude in Microsoft Foundry counts as an eligible service only when the organization meets the requirements.

Those requirements, along with whom to ask, are set out in Anthropic's guidance titled Data handling on Claude in Microsoft Foundry, which customers with HIPAA requirements should read before sending data. HIPAA readiness is one of two arrangements that can be requested on Foundry, the other being legacy zero data retention.